Your newest encryption key is the one to give the old server as its main key when a rollback or restore of self-hosted Claude Managed Agents runs into `sealed under a different encryption key`. It belongs in `CMA_STORE__CREDENTIALS_ENCRYPTION_KEY`. A second value is also involved: the key in use when you took the backup if you're restoring, or the new release's retiring value, where one exists, if you're redeploying. That one goes in `CMA_STORE__CREDENTIALS_ENCRYPTION_KEYS_RETIRING`. Both are set in the `cma-server-keys` Secret on Kubernetes or the old `.env` on Docker Compose.